An accounting firm's invoicing service has been compiled with the same 4.x TypeScript compiler for years. Gareth, who inherited the code, has been asked to add Claude-written payment reminders and wants to know whether the toolchain can stay as it is.

It can't, if he wants a supported setup. The Anthropic SDK for TypeScript, the `@anthropic-ai/sdk` package that gives server-side applications access to the Claude API, supports TypeScript >= 5.0. Version 5.0 itself counts, and so does any later release, but his 4.x compiler falls below the minimum.

Gareth therefore upgrades the project's TypeScript to 5.0 or later and then runs `npm install @anthropic-ai/sdk`. The compiler version is a separate requirement from the runtime version, so he checks that too: on Node.js, the SDK supports version 20 LTS or later, among releases that have not reached end of life.